In the executor-advisor pattern for Claude, two models hold distinct roles. The executor carries out the task. The advisor receives the hard decisions that the executor escalates to it. As a multimodel strategy on Claude Platform, the pattern pairs a lower-cost model with a frontier model so that most tokens are billed at the lower rate. It differs from the other common pattern, orchestrator-worker, in which an orchestrator delegates bulk work to lower-cost workers.